**I only care about chats being created. Must I download the entire Claude Compliance API Activity Feed and filter it myself?**

You can let the API do the filtering. The Activity Feed, served at `GET /v1/compliance/activities`, has an `activity_types[]` filter that accepts activity-type strings, which are the names given to kinds of activity. For chat creation, pass `claude_chat_created` as the value, spelled exactly that way.

The request still needs a key that the endpoint accepts. Without `read:compliance_activities` or the read-only audit scope `read:org_audit`, the call returns a 403 `permission_error` whatever filter you set.